**The preserved-thinking 400 inside a library, proxy or gateway**

The preserved-thinking 400 is the Claude API error raised when the conversation before a replayed `thinking` block has changed. An intermediary sitting between callers and the API should not hide it. If the intermediary catches the error, strips the thinking and retries on the caller's behalf, it should write a log entry stating that it did so.